**Q: Do I need to start a fresh conversation to use a different Claude model? I've always assumed the model is fixed once a chat begins.**

A new conversation isn't required. You can change the model at any point in a Claude chat, and the change applies starting with Claude's next response. Click the model name next to the send button, then pick a model or click "More models" for additional options.

This is handy in older Claude Haiku 4.5 chats on the Free, Pro, and Max plans. Since Haiku 4.5 was removed from the model selector on those plans on October 29, 2026, Claude continues those chats with Claude Haiku 5.5, and you can move them to a different model mid-conversation.